# Timeline of a canva-creator campaign

The canva-creator skill belongs to Anthropic's small-business plugin in the anthropics/knowledge-work-plugins GitHub repository. It executes an approved content brief end-to-end, and nothing advances without explicit approval from the business owner. A run unfolds in this order.

**Before Stage 1.** Among its pre-flight checks, Claude estimates the Canva generation budget and shows it to the owner. The default is 3 candidate designs for every row bound for Canva. One design takes about 5 API calls for autofill, export and polling, and the skill gives Canva's limit as 100 requests per minute.

**Stage 1, posting calendar.** Claude builds the calendar from the brief. The stage ends at Checkpoint 1, where Claude presents the calendar and asks: "Does this match the plan? Any dates to shift, channels to add, or themes to swap?" It iterates until the owner approves, then restates how many rows go through Canva and how many go through text-only drafting. The skill's reasoning is that a miscategorized row is free to catch here and is not free to catch after designs have been generated.

**Stage 2, asset inventory.** This stage covers Canva rows only, and it lists what each template needs against what is already available.

**Stage 3, Canva designs.** Designs are generated for the social posts.

**Stage 4, copy.** Claude drafts captions for social posts and plain-text copy for emails.

**Stage 5, HubSpot staging.** The social sends are staged in HubSpot.

The five stages are sequential, and owner approval gates each of them.